A furniture manufacturer's factory-floor app receives Slack's workspace ID and channel ID whenever a shift lead opens a line's channel. The developer sends the channel ID straight to the call that reads Claude's settings, but that call expects a different kind of ID.

The Claude Tag API, a beta for Claude Enterprise organizations only, assigns its own IDs, so reading a record from Slack's IDs takes two requests.

1. Look up the API ID. Filter List Slack Channels by `slack_workspace_id` (required) and `slack_channel_id`. For a workspace, filter List Slack Workspaces by `slack_workspace_id`.
2. Read the record. Pass the channel's `slch_` ID to Get Slack Channel, or the workspace's `slws_` ID to Get Slack Workspace.

A lookup returns one item when the channel or workspace is set up, meaning that Claude Tag holds a settings record for it. Without that record, no API ID exists for step two.